**Enterprise Admin Console settings in Claude Code 2.1.336: hooks and status line**

Anthropic's Enterprise Admin Console is where some organizations are managed, and Claude Code, Anthropic's agentic coding tool, applies settings from such an organization. Version 2.1.336 widened that set of applied settings with two additions: hooks and a status line. The change was not limited to hooks created afterward. Hooks that had already been saved in the console were included as well.